# Two starting points, one destination: Claude Opus 5.5 and Claude Opus 5.6 compared

Migrations to Claude Fable 5.2 from these two Opus models overlap heavily. Claude Opus 5.6 has the prices, rate limits and default effort of Claude Opus 5.5, so most Claude Opus 5.5 steps apply with `claude-opus-5-6` as the ID being replaced. For Claude Opus 5.5, the Messages API and tool use patterns carry over, along with always-on adaptive thinking and the 400 error for forced tool choice.

| Topic | From Claude Opus 5.5 | From Claude Opus 5.6 |
|---|---|---|
| Reasoning when switching to Claude Fable 5.2 | Kept | Dropped with no error |
| Reasoning when switching back from Claude Fable 5.2 | Dropped | Kept |
| Prefix check | Test before switching | No new test if code already passes |

**Reasoning.** Earlier reasoning travels in thinking blocks. Claude Fable 5.2 can't read those of Claude Opus 5.6, so a conversation that needs them should be finished on Claude Opus 5.6.

**Prefix check.** Claude Fable 5.2 checks each request and returns a 400 error if `system`, `tools` or earlier messages changed mid-conversation and thinking blocks were then sent back. It looks for the same edits as Claude Opus 5.6.

**Structured outputs.** Claude Fable 5.2's schema complexity limits are lower than Claude Opus 5.6's, such as 20 strict tools instead of 256, and exceeding a limit produces a 400 error. Separately, in organizations with customer-managed encryption keys (CMEK), Claude Opus 5.5 supports structured outputs and Claude Fable 5.2 doesn't. There, remove `strict: true` and `output_config.format` and validate the output in code.

**Fallback models.** Claude Opus 5.6 code that names `claude-opus-5-5` as a fallback must replace it with one of Claude Fable 5.2's permitted fallback targets.